Session transcripts persist until deleted in the product served by `/v1/agents`, `/v1/sessions` and `/v1/environments`, where a session is a stateful resource. That product is Claude Managed Agents, currently in beta. Zero data retention (ZDR) eligibility doesn't extend to it, apart from the self-hosted form under Legacy ZDR. HIPAA eligibility is absent too, for Managed Agents and every one of its sub-features.